Rebuttals in a debate-practice app scroll onto the screen piece by piece while Claude writes them. To make the day's opening round snappier, the developer reused the same call at startup with the reply length set to zero, and got an error back.

The idea is sound: a Claude API request with `max_tokens: 0` pre-warms the prompt cache, meaning it processes the prompt, writes the cache at the `cache_control` marker and returns `content: []`. The copied streaming flag is the problem. Pairing `max_tokens: 0` with `stream: true` produces `invalid_request_error`. The pre-warm must be an ordinary non-streaming request, and the real debate rounds can keep streaming. Keep the system prompt byte-identical and send the same `thinking` and `effort` values as the real rounds.

```python
# Python SDK, no streaming on this call
client.messages.create(
    model="claude-opus-5-6",
    max_tokens=0,
    thinking={"type": "adaptive"},
    output_config={"effort": "high"},
    system=[{
        "type": "text",
        "text": DEBATE_RULES,
        "cache_control": {"type": "ephemeral"},
    }],
    messages=[{"role": "user", "content": "warmup"}],
)
```